**An exception to `@path` loading in `ant` stdin bodies**

Stdin bodies in the `ant` CLI normally replace a string like `"@./prompt.txt"` with the file's contents, but certain nullable strings nested in an object are skipped. For those, the Claude API receives the literal path. One affected field is the system prompt override in the agent object of a new Managed Agents session, `agent.system` on `ant beta:sessions create`. Moving the whole object from stdin to the command line fixes it, with the agent's ID in place of the dots:

```sh
--agent '{type: agent_with_overrides, id: ..., system: "@./prompt.txt"}'
```

That structured flag is `--agent`.